Managed Agents and the Messages API do not have equal platform reach for effort, which controls the tokens Claude spends on a response. Every cloud platform lists effort for the Messages API. Four of them list no Managed Agents effort: Amazon Bedrock (bedrock-runtime), Claude Models on Google Cloud (Google managed), Microsoft Foundry (hosted on Anthropic) and Microsoft Foundry (hosted on Azure).